A contractor is hired to speed up a real-estate listing writer built on the Claude API. The client has an eval, a task set that scores listings, and wants to know what they are approving before any test spending begins. The contractor's draft says only "benchmark some options."

The plan for a measured latency search, a comparison of many speed changes on an eval, is more specific and fits in about a screenful. It states what will run, in what order, how long it takes, the price as a range, and what the client will have at the end.

It also lists levers, the changes that can shorten the wait. In are all levers that fit the workload's shape, anything the client named, and any newer levers. Each lever left out gets a line of its own with the reason beside it.